**Surviving an edit without lasting forever**

Nadia, a frontend developer, has a Claude Code mod (a plugin that draws interface) with a pane showing a review checklist's progress. Each time she edits the module, the reload resets her progress variable. She doesn't need the number tomorrow, only for as long as she is working in this session.

`$.state` matches that lifetime. It is meant for values a drawing depends on that should outlive a module reload, which a plain module-level variable does not. Writing a `$.state` value also redraws the places that read it.

It has a firm end. A value in `$.state` is gone when the session ends or when the user runs `/clear`, `/resume`, or `/branch`. If Nadia later decides the progress should still be there after those commands or in a later session, `$.store` is the place for it.